After a customer approves linking their Claude organization to a product under Linked billing (beta), their browser has to land somewhere in that product. The landing address is the redirect URI, which has to satisfy the redirect URI rules. Anthropic associates it with a client ID through the product's registration, known as the OAuth app. Registration starts in the Claude Console, with the **Create** button on the OAuth apps page.